**Two directions for deleting a workspace membership**

A service account's membership in a workspace can be addressed from either end in the Claude API. Starting from the workspace gives `DELETE /workspaces/{workspace_id}/service_accounts/{service_account_id}`. Starting from the service account gives its mirror, `DELETE /v1/organizations/service_accounts/{service_account_id}/workspaces/{workspace_id}`. That service-account-side form belongs to the beta organization API under the name Remove Workspace From Service Account, and it needs an OAuth access token with the `org:admin` scope rather than an Admin API key.